# Code review: a shell check for write access in a Claude Tag Bundle

The script under review calls Get Bundle Repositories, the beta Claude API endpoint that lists the GitHub repositories a Claude Tag Bundle grants to Claude. It is meant to report whether Claude can write to `acme-labs/site`.

```bash
BUNDLE_ID=team-bundle
curl https://api.anthropic.com/v1/organizations/claude_tag/bundles/$BUNDLE_ID/repositories \
    -H 'anthropic-version: 2026-10-21' \
    -H 'anthropic-beta: experimental-claude-tag-2026-10-21' \
    -H "Authorization: Bearer $ANTHROPIC_API_KEY" \
  | grep '"acme-labs/site"'
```

**The curl command is fine.** The URL, the two `anthropic-` headers and the bearer token need no change.

**`BUNDLE_ID` is wrong.** The path parameter `bundle_id` is the Bundle's identifier, a string that starts with `capp_`, such as `capp_011CZkZjLP1cWxj5EtMmdgbq`. The value `team-bundle` lacks that prefix.

**The `grep` ignores the level of access.** It searches the whole body, so a match in `read_only_repositories` would be reported as write access. Only `repositories` lists write grants.

**The exact match misses wildcards.** An entry is either `owner/repo` or `owner/*`. The second form stands for every repository that Claude's GitHub App reaches in that GitHub organization. A Bundle holding `acme-labs/*` would fail this check even if the App reaches `acme-labs/site`.

**Enterprise hosts need a prefix.** On a GitHub Enterprise host, `host/` is placed in front of the entry, and the comparison string has to include it.

The suggested replacement for the last line is:

```bash
  | jq '.repositories | any(. == "acme-labs/site" or . == "acme-labs/*")'
```

One limit remains. A wildcard match shows an organization-wide grant, which covers `acme-labs/site` only if Claude's GitHub App reaches that repository.